**Get Chat Project Usage (Claude API)**

Get Chat Project Usage is an endpoint in the organization analytics part of the Claude API. It returns per-project activity for a given day, so its results are broken down by individual chat project. The call uses the HTTP GET method:

```
GET /v1/organizations/analytics/apps/chat/projects
```

Results come back with cursor-based pagination, a scheme in which a cursor marks a position in the result set so that the data can be read one page after another.